A marketplace in Claude Code is a catalog of plugins, and Claude Code has to know about it before you can install from it. Adding one is needed only when the plugin you want isn't in Anthropic's official marketplace, and you add it once. Its plugins then appear on the **Discover** tab of `/plugin`. Install them with `/plugin install <plugin>@<marketplace>` in a session or `claude plugin install <plugin>@<marketplace>` in your shell, where `<marketplace>` is the name the marketplace registered under.